During a pilot, Obinna switched Claude on by hand in a newsroom's research channel. The pilot is finished, and he keeps a spreadsheet of channels he must toggle separately whenever the workspace setting changes.

He can drop the spreadsheet by making those channels follow their parent again. In Claude Tag, the Claude that works in Slack channels, each scope (Slack overall, a workspace or a channel) can take its value from the scope above. Obinna has two ways to restore that on the channel's page:

- With the channel's switch on, go to Advanced and set Claude Tag version back to Inherit.
- Click the Use inherited setting link under the switch.

A byline in that spot, reading "Inherited: On" or "Inherited: Off", shows what the scope above passes down, up to the point when an admin sets the switch directly.